Who do you ask if you want to use the self-hosted version of Claude Managed Agents? It depends on your Claude Console membership. If one of your organizations has been granted access, signing in to the Claude Console and switching over to that organization is the step to take. If none of them has it, get in touch with your Anthropic account team and request access to self-hosted Claude Managed Agents.